Code execution and file creation, the Claude app feature that generates Excel, PowerPoint, Word and PDF files, has full support for multiple languages. That support applies in two places: the user interface and the generated files themselves. Files come out with proper formatting and follow regional standards. The feature is available on Free, Pro, Max, Ultra, Team and Enterprise plans on web, desktop and mobile.